The code that fetches outside data runs third when Claude asks a server for information, yet developers often write it before anything else. After that function exists, they typically create a JSON schema specification, write handling for the ToolUse and ToolResult parts, and include the schema with the request sent to Claude. These four tasks are the practical work of implementing tool use, the feature that connects Claude to external data sources, in the approach that the Claude with Amazon Bedrock course in Claude Academy teaches.